A podcast network runs a private login server for its episode-archive tool. The developer can edit everything both servers publish, no in-house client reads those documents to sign in, he doesn't mind tunnel addresses appearing in them, and the login server adds no issuer of its own to the post-login redirect.

Those four facts rule out every case for Tunnel OAuth configuration, the connector setting in Claude Enterprise that holds OAuth URLs. That leaves **split metadata** for his MCP server behind an MCP tunnel. With this method, the metadata documents (the authorization server's metadata and the MCP server's `/.well-known/oauth-protected-resource`) list one hostname for browsers and a tunnel hostname for Claude.

There are two consequences to plan for. The `issuer` changes for each application that validates it, so he lists those applications first. Members who are already connected might also need to connect again.